# Decision guide: what to save before a Claude Desktop worktree session is archived

In the Code tab of the Claude Desktop app, a session can run in its own Git worktree, an isolated copy of the project. Archiving such a session can lose work in the worktree, so check which of these cases applies first.

| What the worktree holds | What Desktop does | What you do |
|---|---|---|
| Files that Git ignores, such as `.env` | They don't count as changes, so Desktop can delete the worktree | Copy them to a folder outside the worktree before the session is archived |
| Uncommitted changes that Desktop asks you about | **Archive anyway** discards them | Cancel and commit them if you want them |
| Only untracked files | Desktop can delete them without asking once a pull request that Claude opened in the session merges | Commit the ones worth keeping before that merge |
| Uncommitted changes in any other case | The worktree stays on disk with its changes | Unarchive the session to keep them |

The last row has a time limit for local sessions. Desktop removes both the worktree and its changes about 30 days after the session is archived or you last open it, whichever is later. To keep the changes, open the session from your archived sessions and select **Unarchive**.

Reaching the archive in the current layout starts in the sidebar's session list. Hover over a heading to reveal the **Group and sort** icon and click it, select **View all**, and open the **Archived** tab. When that tab isn't shown, open the **Active** menu and select **Archived**.